Designers who want to know what their product already has before drawing something new can ask Claude to gather every surface that solves the same problem and name the pattern worth reusing. The job is estimated at roughly 10 minutes and runs in Claude Cowork. This use case is called a pattern consistency audit, and it belongs at the point just before a new pattern is proposed.